Ayodele Schwartz handles social media for a yoga studio. One Instagram audience is doing well and she wants a copy of it to test new wording, a popular post deserves paid reach, and the owner wants a hard limit on spending.

Windsor.ai for Paid Media, a Claude marketplace plugin, lists Meta Ads changes for all of this. It can create campaigns, ad sets and image, video and click-to-message ads, and it can duplicate ad sets. Targeting, bids, schedules, ad copy, images and buttons can be edited. It sets budgets and spend caps, pauses or enables, and boosts posts. Ayodele would duplicate the ad set, edit its copy, boost the post and set a spend cap. The listing says Claude asks for confirmation of each change, and new ad sets and ads start paused or as drafts.